**Opening the same URL that the policy checked**

The address your URL policy approves and the address your browser loads should be identical. A bare host like `example.com`, which `claude-opus-5-6` or another supported model can send, puts that at risk: both the policy and the driver receive the text unmodified, and each has to supply the missing scheme. Sharing one test keeps them in agreement:

```typescript
const SCHEME_PREFIX = /^[a-z][a-z0-9+.-]*:/i;
const withScheme = SCHEME_PREFIX.test(url) ? url : `https://${url}`;
```

Apply it to URLs in your policy function and again in `navigate`, the driver method of the browser toolset that is in beta in Anthropic's TypeScript and Python SDKs.